Where do the credentials go when a Claude Managed Agents agent uses MCP (Model Context Protocol) servers? The agent's `mcp_servers` declaration takes none, so they are supplied with the session. Store them in one or more vaults, then list those vaults' IDs when starting the session; the beta TypeScript method `client.beta.sessions.create` reads them from `vault_ids`.

```typescript
// two existing vaults holding credentials for the agent's MCP server URLs
const session = await client.beta.sessions.create({
  agent: agent.id,
  environment_id: environment.id,
  async_tools: { type: "enabled" },
  vault_ids: [ticketsVault.id, docsVault.id],
});
```